**An hour for the handbook, five minutes for the scratch notes**

Some prompts hold one block worth caching for an hour and another that needs only 5 minutes. The Claude API allows that split, provided the 1-hour block comes earlier in the prompt than every 5-minute one. A single request-level setting cannot assign separate lifetimes to chosen blocks, which rules out automatic caching as the tool for the job. Per-block TTL is set with explicit `cache_control` markers, adding `ttl: "1h"` to the long-lived block:

```json
{"type": "text", "text": "<handbook>", "cache_control": {"type": "ephemeral", "ttl": "1h"}}
```